Rafael, who founded a translation agency and writes its software, is about to hire his first engineer. He wants the agent he builds this week to leave behind files the new hire can read.

The launch-your-agent skill, a Claude Code skill for building on Claude Managed Agents from the repository anthropics/launch-your-agent, produces a folder named `my-agent/`. It contains six things:

- the build sheet
- the exact API payloads
- a resumable launch script
- an eval scaffold
- an overview page
- a NEXT-DIRECTIONS.md file laying out v1/v2

The skill scopes a v0 and sets everything bigger aside as later versions, so NEXT-DIRECTIONS.md is where the engineer finds the planned next steps. Rafael can hand over `my-agent/` alongside the live managed agent in his Console.